Kofi's team ships the same SDK in two languages. Reviewers repeat identical checklist comments on every pull request, and someone rewrites each merged change by hand for the second library.

Both jobs fit cloud scheduled tasks in Claude Code (research preview, formerly routines) with a GitHub trigger, which runs a saved prompt in response to repository events.

For code review, the trigger runs on `pull_request.opened`. The task applies the team's own checklist, leaves inline comments for security, performance, and style issues, and adds a summary comment so human reviewers can focus on design.

For the library port, the trigger runs on `pull_request.closed`, filtered to merged PRs in one SDK repository. The task ports the change to the parallel SDK in the other language and opens a matching PR, keeping the two libraries in step.